**Q: I was browsing Anthropic's legal repo and saw something called saas-msa-review. What is it for?**

It is a reference skill in the commercial-legal plugin (titled the Commercial Counsel Plugin) in Anthropic's GitHub repository anthropics/claude-for-legal. The skill holds instructions for Claude on reviewing SaaS (software-as-a-service) subscription agreements, and it concentrates on the terms it says matter most in subscription deals: auto-renewal mechanics, price escalation, data portability, uptime SLAs (service-level agreements) and subprocessor rights. The plugin serves in-house commercial contracts teams, and its README says every output is a draft for attorney review, not a legal conclusion. The file sits at `commercial-legal/skills/saas-msa-review/SKILL.md`.